**Q: If I schedule the Common Room watchlist for Monday mornings, it remembers the previous run and picks up from there, right?**

No. The watchlist skill in the Common Room plugin does suit a scheduled run, and every Monday morning is its own example, but nothing records when the last run happened. The scheduled task's prompt should therefore name the window, meaning the period to check for changes, and that window should match how often the task runs. For a weekly task, "since last Monday" or "the last 7 days" would fit. The skill's default window is the last 7 days unless the seller gives a start date, and it tells Claude to state the window in the report's heading.